Caches, temp files, build artifacts and `node_modules` are the four categories that one Claude marketplace plugin names as the things it clears. Its listing states that they are cleared in a phased cleanup, with the aim of preventing and recovering from disk-full errors in Cowork session virtual machines and Claude Code environments. The plugin making this claim is Vm Disk Cleanup.